**What happens at 500 MB and at 1 TB in the Files API**

Each file stored with the Files API may be up to 500 MB, and each organization may store 1 TB in total. Sending a 600 MB file goes past the per-file maximum, so the response is status 413, the File too large error. An organization that has filled its 1 TB allowance sees a different code: status 400, the Storage limit exceeded error.